**The tool search tool versus search results blocks**

The tool search tool lets Claude search an application's tool catalog and load only the tool definitions it needs. Search results, despite the similar name, are a different Claude Platform feature. They are content blocks that carry the application's own search results, each with a source and a title. Claude can cite those blocks in the same way that it cites results from web search.